**Mixed date formats across slides: how serious is that for ib-check-deck?**

It counts as Minor, the lowest of three severity levels in the ib-check-deck skill of the Pitch Agent plugin, found in Anthropic's anthropics/financial-services repository. Minor issues are described as "polish items", and four kinds are listed: font or color inconsistencies, date format variations, spacing or alignment issues and orphaned text. The two higher levels are Important, for issues that should be fixed, and Critical, for issues that must be fixed before client delivery. A date that is factually wrong belongs to Critical, as a factual inaccuracy.